XML tags around each section of a legal summary let code parse the sections out as a post-processing step. In Anthropic's example, Claude Opus 5.6 is prompted to nest the bullet points for each requested detail inside an XML header such as `<parties involved>`. The approach yields structured summaries that all follow the same pattern, and the structure can be adapted to the developer's use case.